**Q: Brand Voice plugin: can I audit what went into the guidelines?**

Yes, through the "Appendix: Sources" table. The guideline template in Tribe AI's Brand Voice plugin for Claude Cowork gives each source a numbered row that records its title, platform, type, date, the key sections used from it, and a confidence rating of High, Medium or Low. AUTHORITATIVE and OPERATIONAL are two of the type values; the "etc." in the placeholder shows that they are not the full list.

```markdown
| # | Source | Platform | Type | Date | Key Sections Used | Confidence |
|---|---|---|---|---|---|---|
| 1 | [title] | [platform] | [AUTHORITATIVE/OPERATIONAL/etc.] | [date] | [sections] | [H/M/L] |
```